At step 5, the `inspection-to-capa` skill in Claude for Manufacturing has Claude propose ranked candidate causal chains. Each candidate is laid out as a chain, with both supporting and contradicting evidence attached to every link, and it comes with the cheapest test that would confirm or kill it. The skill forbids a single confident verdict, giving this reason: "a confident wrong root cause closes the investigation and the fix fails."